**`id_token_signing_alg_values_supported` versus an app's own setting**

`id_token_signing_alg_values_supported` in the discovery document for signing in with Claude (Beta Service) lists both `ES256` and `RS256`. An individual app uses just one of them. ES256 applies unless the app is switched to RS256 in the Claude Console. The app should accept only the algorithm that it is set to, with one exception: during a switch.